Program access for the Cyber Verification Program is something that you turn on for a linked cloud account as a separate step. This applies when the account is an AWS account or a Google Cloud project. First you link the account in Anthropic's Verification Portal, and afterward you turn on program access for that linked account. Completing the link alone leaves this step undone.